**Q: How detailed should our plan be for switching over to the agent, and for pulling it if something breaks?**

Anthropic's forward deployed engineering (FDE) team makes two recommendations in the rollout step of its agent playbook. First, plan the cutover, the switch from the current process to the agent, before go-live. That plan should include cases already in flight. Second, define a rollback trigger, the condition under which the agent is pulled back. The FDE team's test for that trigger is that it be "specific enough for whoever is on call to act on without a meeting."